An open workflow run changes the rules for `sessions.archive()` and `sessions.delete()` in Claude Managed Agents. While such a run is open on the session, checking the session status does not settle whether cleanup is safe. Either call might return a 400 even when the status is `idle`, and an archive that succeeds ends the run. Before making either call, ask the agent to stop its runs, or wait until each run has ended.